**Q: How does Claude decide what to research for a client meeting? Is there a cap?**

The /pre-meeting skill of Claude for Financial Advisors searches up to three topics per run on a connected research platform, without asking first. A topic is a market, economic, sector, portfolio-construction or planning subject the meeting will turn on. Topics the advisor named go first; if there are more than three, Claude dispatches the first three and says in chat which it left. Remaining slots go to topics that meeting notes, CRM notes or correspondence name as something the meeting will turn on, never to one worked out from a figure. A topic past the three is offered in the close. With no topic, the research source is not read and doesn't appear in the doc.